A team building AI tools and needing help with MCP development is pointed to mcp-builder, while a team doing frontend development is pointed to the frontend-design plugin. Document workflows call for installing the docx, xlsx and pdf skills, and general productivity calls for the core skills bundle named anthropic-agent-skills. These pairings of need and Claude Code plugin are the ones given by claude-automation-recommender, the read-only skill in the claude-code-setup plugin of anthropics/claude-plugins-official.